Geng Sng, CTO of the cybersecurity startup Cogent, said in the company's case study on claude.com that "AI has shifted the balance of power in cybersecurity." In Sng's account, attackers now automate most of the attack lifecycle, which compresses work that once took weeks into hours. Defenders, Sng said, still depend on fragmented tools and manual coordination.